The Claude Fable 5.1 and Claude Mythos 5.1 system card is a single Anthropic document that serves both models. Its address, https://www.anthropic.com/claude-fable-5-1-mythos-5-1-system-card, carries both model names. Claude Mythos 5.1 offers the same capabilities as Claude Fable 5.1, but only to organizations verified through Anthropic's verification programs. The shared card covers safety evaluations and deployment decisions for the pair.